A language school collects written homework all week, and teachers open the feedback on Monday morning. The developer's script sends each essay to the Claude API the moment it arrives, as if someone were watching the screen, although nobody reads the result for days.

Work like this belongs on the Batch API, the Claude cost lever for any workload where no one is waiting on the response. Batch processing is a free win: it lowers what the school pays without lowering output quality. What it adds is latency, which costs nothing when feedback is due on Monday.

That same delay rules it out whenever a user is waiting. The school's live conversation-practice feature, where a student types a sentence and expects a reply, should stay off the Batch API. The developer sorts traffic by whether a person is waiting and batches only the homework.